**Do I need two versions of my tool schema, one sync and one async?**

*I already have `run_tests` working on the Claude Messages API and would rather not fork it.*

One definition is enough. A custom tool that you answer asynchronously keeps its usual `name`, `description` and `input_schema`, with no flag for async behavior:

```json
{
  "name": "run_tests",
  "description": "Run the test suite of one package. A run takes minutes.",
  "input_schema": { "type": "object", "properties": { "package": { "type": "string" } }, "required": ["package"] }
}
```

What makes a call async is your answer: a `tool_result` with `status: "running"`, followed later by another `tool_result`. You must also declare the wait tool in `tools`. Only custom tools that the request defines qualify, so server tools, MCP connector tools and Anthropic-schema client tools such as bash can't be async. The model must be Claude Opus 4.8 or newer.